After requesting years of chat history from Claude, Olu, a screenwriter, clicks the emailed link and receives one tiny file. It's named manifest.json, and it's far too small to hold his conversations. He's about to delete it and try again.

He should open it instead. When a Claude data export downloads only manifest.json, that file holds the links to the actual data.

Olu stays signed in to the same Claude account that requested the export. He opens the first link from manifest.json and lets that file finish downloading. Then he opens the next link, waits again, and continues one link at a time until he has every file.